An office administrator, Dele, has been copying Slack messages and email excerpts into a chat with Claude by hand every Friday, then asking for a roundup of company news. The pasting takes an hour, and he only captures what he happened to notice.

To create a company newsletter from the channels themselves, Claude needs access to Dele's workspaces. The required setup is short: he opens Settings > Connectors, finds the Slack connector and the Google Drive and Gmail integrations, and enables them. These link Claude to the places where his company's discussions and documents live. With that access, Claude can read across the channels and identify which updates are important enough to include. Dele's Friday task becomes telling Claude which week to summarize and which channels or topics matter most.